A demand forecast is not part of every reorder decision in StockPilot, the example inventory agent in Anthropic's `anthropics/cwc-workshops` repository. Claude is directed to get `forecast_qty`, `confidence` and `flags` from the forecasting skill only when a task reaches more than 14 days ahead or refers to a promo or season. Supplier lead time, `lead_time_days`, comes from the supplier picked with the supplier-selection skill, while escalations are written using notify-templates. The skill that links these pieces together is reorder-policy.